# How to bundle a self-contained Python script in an Agent Skill

An Agent Skill that needs reusable logic should keep it in a script under `scripts/` that declares its dependencies inline. The agent then runs one command, with no manifest file and no install step.

**1. Declare the dependencies.** PEP 723 is the Python standard for inline script metadata: a TOML block written in comments between `# ///` markers. Save this as `scripts/extract.py`:

```python
# /// script
# dependencies = [
#   "beautifulsoup4",
# ]
# ///

from bs4 import BeautifulSoup

html = '<html><body><h1>Welcome</h1><p class="info">This is a test.</p></body></html>'
print(BeautifulSoup(html, "html.parser").select_one("p.info").get_text())
```

**2. Run it.** The recommended command is `uv run scripts/extract.py`. It creates an isolated environment, installs the declared dependencies and runs the script. `pipx run scripts/extract.py` supports PEP 723 as well.

**3. Make it reproducible.** Replace the bare package name with a PEP 508 version specifier such as `"beautifulsoup4>=4.12,<5"`. Constrain the Python version with `requires-python`. For full reproducibility, create a lockfile with `uv lock --script`.

**4. Tell the agent about it.** List the script with a short description in `SKILL.md`, the skill's instruction file, so the agent knows that it exists. Follow the list with a workflow step that runs it:

````markdown
## Available scripts

- **`scripts/extract.py`** — Prints the text of the info paragraph

## Workflow

1. Run the extraction script:
   ```bash
   uv run scripts/extract.py
   ```
````

**5. Keep the path relative.** `scripts/extract.py` is written relative to the skill directory root, and the agent resolves it automatically, so an absolute path is unnecessary. A code block in a support file such as `references/*.md` uses the same path, because the agent runs commands from the skill directory root.